**New to AWS here. What do I need to know to shrink long Claude conversations through bedrock-runtime while preserving the latest exchanges?**

Three things matter for keep-tail compaction, the beta feature that replaces older turns with a summary block and resends recent turns verbatim after it. First, Amazon Bedrock (bedrock-runtime) makes it available through the InvokeModel API. Second, the beta `compact-2026-09-04` goes in the request body there. Third, the model list is the Claude API's list with two removed: Claude Mythos 5 and Claude Mythos Preview.

That leaves 16 models: Claude Fable 5.2, 5.1 and 5; Mythos 5.2 and 5.1; Opus 5.6, 5.5, 5, 4.8, 4.7 and 4.6; Sonnet 5.6, 5.5, 5 and 4.6; and Haiku 5.5. Plain Amazon Bedrock has its own, shorter list of 11.